A marketing director at a software company wants to use email addresses gathered for account support to promote a new product, and to build a fresh set of customer interest tags. The company's policy says the addresses are used only for support.

Two conflicts named in the use-case-triage skill of the privacy-legal plugin, in Anthropic's claude-for-legal repository, apply here. The first is a purpose conflict: the policy says "we use data only for [purpose]" and the activity uses the data for a new purpose without fresh consent or a legitimate interest assessment. The second concerns user rights: the policy specifies the rights it offers, and the activity creates a new data category that the rights process wasn't built for.

Claude is told to look for both during the policy conflict check of `/privacy-legal:use-case-triage`, and to classify a direct conflict as STOP.